**Flagging a doubtful gain on one variant**

A round's improvement may fail to replicate, and the report header is the place to note that. In `/claude-api hillclimb`, which changes a Claude-powered app and reruns its eval each round, a caveat like `"val lift not replicated on a second seed"` goes in `suspicious`, a short account of the change in `description`, and one of `"system_prompt"`, `"skill"`, `"tools"` or `"code"` in `target`. These optional fields make up the variant's `summary.json`. Aggregate scores stay out of it, since the report recomputes them from `results.jsonl`.